For setting up, running or troubleshooting CrowdSec with Claude, the Claude marketplace's Plugins page has a matching entry. According to its listing, it spans installation, configuration, operation and debugging, and it reaches into areas such as cscli, LAPI/CAPI, the hub and bouncers. That entry is the CrowdSec operational skill, found at claude.com/marketplace/plugins.